The token-generator package for your language mints short-term API keys for Claude Platform on AWS, the Anthropic-operated service whose requests are normally SigV4-signed. These keys cover cases where SigV4 isn't practical, such as a browser or a simple script, and they last 12 hours at most. The minted key goes to the client as `api_key`, shown here in Python with the region and workspace ID read from the environment:

```python
from anthropic import AnthropicAWS

client = AnthropicAWS(api_key="...")  # minted short-term key
```